A developer at a school district opens a generated math lesson file and wants to know where the subject, the standard and the opening task are stored.

The `k12-lesson-plan-creation` skill, in Anthropic's k12-teacher-skills repository, registers math content in the `shared` part of `lesson.json`, from which the documents pull it. `shared.subject` is `"Mathematics"`. `shared.smps` holds the 2–3 SMPs (Standards for Mathematical Practice), named verbatim. `shared.standard_code` and `shared.standard_text` hold the CCSS-M (Common Core math) standard, verbatim. `shared.anchor_task` has one part for each audience:

```
{teacher: <launch script + facilitation note>, student: <the task as
  the student reads it, second person>}
```

The student page pulls that task into its warm-up with `from_shared:anchor_task`.